A translation agency's developer has finished an eval of a Claude-powered subtitle localiser and finds two report scripts mentioned in the Claude API skill. She worries that picking the wrong one will change the numbers she tracks from week to week or force her to reshape her results.

Both scripts are report builders under `shared/evals/report/`. `build-report.mjs` is the full viewer, and `build-report-lite.mjs` is the lightweight one. Each reads the same flow directory, `.claude/hillclimb/<flow>/` in her project, where the eval's results are stored, and each writes the same `trajectory/scores.tsv`. The choice comes down to what is on disk. If `build-report.mjs` sits next to the lite script in the extracted skill directory, she runs the full builder. Otherwise she runs the lite one. Either runs with `node` or `bun`, whichever is on PATH.